Is there any recorded session where the people who make Claude Science show it working and take questions?

Yes. Anthropic offers an on-demand webinar titled "Claude Science AMA: How to accelerate scientific discovery." Claude Science is Anthropic's AI workbench for scientific research, and in this session its product team gives live demos and holds an open Q&A on how to accelerate scientific discovery. The featured speakers include Alexander Tarashansky, PhD, the Claude Science Lead Engineer at Anthropic, and Araba Koomson, an Account Executive at Anthropic. Faith Ogundimu, a PhD candidate in cancer epigenomics research at RCSI and a Claude Science hackathon winner, is the third featured speaker.